**PHP: will `allowedHosts` clear a "restricted network access" error?**

I set up our Claude Managed Agents environment from PHP. Code in the `limited` cloud sandbox gets a 403 beginning `Requests sent from a sandbox with restricted network access are not allowed to use this endpoint.` Sounds like networking, so I plan to extend the host list.

**Answer:** That edit won't help. The message comes from the Claude API itself, so the environment's host list has no effect on it. This holds whatever your SDK calls the field: `allowed_hosts`, `allowedHosts` in PHP and Java, or `AllowedHosts` in C# and Go. For the 400 and 403 sandbox-restriction errors in Managed Agents (beta), the fix is to move the call out of the sandbox. The host list matters for a different 403, the one that names a blocked host.